**Q: The Azure half is ready. Isn't that all it takes to bring our own key to Claude?**

There are prerequisites on the Claude side too. Before you set up a customer-managed encryption key (CMEK) with Azure Key Vault, CMEK must be turned on for your organization, the Compliance API must be on, and Anthropic must have approved your organization for Access Transparency.

Your role matters as well. On Claude Platform, the person doing the setup has to be an Organization Admin. On Claude Enterprise, that person has to be an Owner or Primary Owner. Claude Enterprise customers have one more item to review: some features turn off or change under CMEK, so find out which ones before you begin.